**When the stack name and `RoleDigest` disagree**

A mismatch between the CloudFormation stack's name and its `RoleDigest` value halts the deploy immediately, with no changes made. The usual fix is to rerun the command from the **Connect storage** dialog in the Claude Console without editing it. One case differs: a differently named stack that you were updating should be left untouched while you reach your Anthropic account team. During Amazon S3 customer-owned storage setup for the Enterprise Frontier Safeguards (EFS) beta, this mismatch appears as an error about `Fn::Select`.